Picking a different Claude model does not move an app out of beta when it uses Claude through Apple's framework. Whether the app selects `claude-sonnet-5` or `claude-opus-5-5`, the status is the same, because the beta label applies to every model. The supported path on the Claude API is the Messages API, which covers all models in beta. This availability describes the Apple Foundation Models integration, provided by the Swift package Claude for Foundation Models.